**Local certificate generation under programmatic access**

Programmatic access has the MCP tunnel stack generate its certificate authority (CA) and server certificate locally, then register only the CA's public certificate with Anthropic. The private key never leaves your environment. Two duties stay with you: securing the private keys and renewing the server certificate before it expires. MCP tunnels are a research preview feature of Claude Platform.